**Scheduled task retries after server errors**

Scheduled tasks on third-party (3P) deployments began retrying certain failed runs in Claude Desktop v5.1231.0 (2026-11-10). A run qualifies when it fails on a server error from the provider or gateway, such as 500 or 529, before Claude responds. Retries end six hours after the first failure. The same release changed sign-in so that one refused token renewal no longer ended a sign-in through the gateway or identity provider.